# Questions and answers: Claude fast mode and US-only pricing across platforms

**What does fast mode cost at Anthropic's prices?**
Fast mode raises output tokens per second by up to 2.5x for a premium. Per million tokens, Claude Fable 5.2 and Claude Mythos 5.2 cost $16 input and $80 output. Claude Opus 5.6 and Claude Opus 5.5 cost $8 and $40. Claude Opus 5, for which fast mode is in research preview, costs $10 and $50.

**Does a very long prompt change those rates?**
No. They cover the whole context window, so a request above 200k input tokens pays the same per-token rate.

**Which Google Cloud offering charges $8 / $40 for Claude Opus 5.6 fast mode?**
Those prices apply on Claude Models on Google Cloud (Anthropic managed). On Claude Models on Google Cloud (Google managed), Google Cloud sets fast mode prices itself, and that includes Claude Opus 5.6.

**Do the two offerings also differ on US-only inference?**
Yes. For Claude 4.6 and later models, US-only inference carries a 1.1x multiplier on the Anthropic managed offering, just as it does on the first-party Claude API and Claude Platform on AWS. The Google managed offering is partner-operated and has independent regional pricing, as does Amazon Bedrock.

**How does Claude in Microsoft Foundry keep inference in the United States?**
An Azure-hosted deployment can use the US Data Zone Standard deployment type. That choice corresponds to `inference_geo: "us"` on the Claude API, and the 1.1x multiplier is identical.